# Decision guide: Claude Code commands tied to your account

Several Claude Code commands depend on a subscription or on account eligibility. Match the need to the command, then check the condition.

**"A usage limit just blocked my request."** Run `/rate-limit-options`. It lists ways to keep working after a claude.ai usage limit stops a request: wait and continue automatically once the limit resets, add usage credits, or move to a higher plan. A claude.ai subscription is required, and the rows for waiting and continuing need Claude Code v2.1.234 or later. You may see the menu without asking, since Claude Code can open it by itself when you reach a limit at your own terminal.

**"I want to reach this session from claude.ai."** Run `/remote-control`, or its short alias `/rc`. The command makes the current session available for Remote Control from claude.ai, which needs a claude.ai subscription. If you are signed out, the command prints that requirement along with instructions for signing in.

**"I want to check or change my privacy settings."** Run `/privacy-settings`. It lets you view and update those settings, or gives you a link to them on claude.ai. Only Pro, Max, and Ultra plan subscribers have it.

**"A friend wants to try Claude Code."** Look for `/passes`, which shares a free week of Claude Code with friends. It is visible only when your account is eligible.

| Command | Condition |
|---|---|
| `/rate-limit-options` | claude.ai subscription |
| `/remote-control` | claude.ai subscription |
| `/privacy-settings` | Pro, Max, or Ultra plan |
| `/passes` | Eligible account |